Owen wants timing data for his team's AI sessions. He expects to set up a second destination for it, and he wonders whether the timing records will be swollen with conversation text he has no use for.

Traces (beta) in Claude Desktop on third-party (3P), turned on by setting `otlpTracesEnabled` to `true`, need no separate destination. They use the same `otlpEndpoint` and `otlpProtocol` as the rest of the OpenTelemetry export. That includes the gRPC fallbacks, in which Claude tab sessions configured for `grpc` export over `http/protobuf` on Windows, or on other platforms when the Claude Code engine is given an HTTP proxy.

Content follows the existing setting too. The `otlpContentCapture` categories that control events also control span and span-event content. Owen has enabled no categories, so his traces carry metadata only: timing, tool names, durations, and token counts.